Claude Code artifacts are live, interactive web pages that Claude publishes from a session to a private URL on claude.ai, such as an annotated pull request walkthrough or a dashboard. Their content is stored on Anthropic-operated infrastructure. Publishing is available on Pro, Max, Ultra, Team, and Enterprise plans, and a new artifact stays private to its author until the author shares it.